Priya is building a headless bot on Linux that joins video sessions, and she wants one place that decides how the program reacts when people arrive, leave or mute. The session-join example in the Zoom plugin, part of the anthropics/knowledge-work-plugins GitHub repository, puts that logic in `BotDelegate.cpp`. The file includes `BotDelegate.h` and implements the callbacks of `BotDelegate`, a class that extends the Zoom Video SDK interface `IZoomVideoSDKDelegate`.

```cpp
// BotDelegate.h
class BotDelegate : public IZoomVideoSDKDelegate {

// BotDelegate.cpp
#include "BotDelegate.h"

void BotDelegate::onSessionLeave() {
    printf("[EVENT] Session left\n");
    running_ = false;
}
```

The implemented callbacks cover session events, errors, user events, password events, host, manager and name changes, and raw audio. Most of them log what happened with `printf`, so Priya can watch the events in her terminal first and then add her own handling to each method.